**Later changes to refusal fallbacks in the Python SDK**

After fallbacks on refusal arrived in the Anthropic Python SDK, two more releases refined them. A server-side fallbacks default option and a wider set of client-side fallback credit token types came on 2026-07-24 with version 0.120.0. Earlier, on 2026-06-18, version 0.111.0 started labeling the requests made through the refusal-fallback middleware, and the label it used was `fallback-refusal-middleware`.